Guessing token counts from the length of a string can be inaccurate enough to flip which of two configurations looks cheaper, and the audit checklist of Anthropic's eval-audit-and-sweep skill says errors of that size are routine. Its remedy is to read the numbers from the usage block that the API returns and store them per trial: input tokens, output tokens and, if the API reports them, cache-read and cache-write tokens. The check appears in `audit.md`, in the anthropics/cwc-workshops repository, under the name "Token accounting from the API, not estimated."